Auto mode and bypass-permissions mode in Claude Code were both improved in version 2.1.97, released April 8, 2026: they auto-approved the prompts that the sandbox raises for network access. The sandbox setting `sandbox.network.allowMachLookup` was also improved in that version, and the change was that the setting took effect on macOS.